Reading through an example test setup, a bootcamp instructor expects a question from her class: the evaluation tool runs on node.js and accepts prompts in many formats, so why are these prompts written as Python code?

The example is the end-to-end evaluation in the Retrieval Augmented Generation (RAG) cookbook of Anthropic's claude-cookbooks repository, and the tool is Promptfoo. The answer is reuse. RAG in this cookbook needs the `VectorDB` class, which is defined in `vectordb.py`. Writing the prompts in Python allows the evaluation to reuse that class.

The prompts take the form of prompt functions, code that returns the prompt. They are identical to the functions in the `guide.ipynb` tutorial notebook except that they return the prompt and leave the Claude API call to Promptfoo. The instructor can point her students to `vectordb.py` to find the class.